For a code review agent, Amara wants most tools available, but she sees no reason for it to search the web or to have the write tool.

The Anthropic Terraform provider's `anthropic_beta_bedrock_agent` resource, which defines a Managed Agents agent on Amazon Bedrock, handles this per tool. In `tools.agent_toolset_20260401`, the `default_config` block has an `enabled` value that says whether tools are available to Claude by default; it is true if not specified. The `web_search` and `write` configs, under `tools.agent_toolset_20260401.configs`, each have their own Boolean `enabled`. That attribute sets whether the individual tool is enabled and available to Claude, and it overrides the `default_config` setting.

```terraform
web_search = { enabled = false }
```

```terraform
write = { enabled = false }
```

With these two configs, Amara keeps the default for other tools while web search and write are turned off.